A backend developer has a feeling that his routine has changed. He types roughly as many requests into his coding assistant as he did in spring, yet each one seems to run much longer before he steps in. He wonders whether others see the same thing.

Anthropic's aggregate data on Claude Code usage from March to September 2026 matches his impression. Across that period the number of prompts per session held steady. What changed was the work done per prompt: Claude worked 3.3x longer on each prompt and made more than 40% more model calls per prompt, while interruptions fell by 68%. Anthropic published these figures in its article on Claude Opus 5.5 and context-heavy coding sessions, linking them to developers deploying agents in increasingly sophisticated ways as model capabilities improve.